**Q: I have a provider's NPI number. What can I get from it?**

With the NPI MCP connector, `npi_lookup_provider` looks up a specific provider by their 10-digit NPI number. It returns the provider's demographics, addresses, specialties and identifiers. The tool is listed in the Healthcare MCP Tool Reference for the Prior Authorization Review Skill, a Claude Code skill for health insurance payers in Anthropic's anthropics/healthcare repository. The connector has two other tools. `npi_search_providers` finds providers by name, location, specialty or organization, and `npi_verify_credentials` validates NPIs in batches.